Implicit requests are support tickets in which the customer expresses a need indirectly. "I've been waiting for my package for over two weeks now" might, for example, be a request for order status. When routing tickets with Claude, the fix is to supply some real customer examples of such requests together with the underlying intent. For particularly nuanced intents, the prompt should also say what sets each apart, so that Claude can apply the same distinction to other tickets.